**True or false: a self-test on MCP tunnels in Claude Enterprise**

An MCP tunnel in Claude Enterprise carries requests to a tunnel stack that an organization runs itself, and the stack's proxy connects to the organization's MCP servers. Judge each statement before reading its answer.

**1. A release of the tunnel software is listed by its version alone.**
False. The list of releases gives digests as well as versions, so an operator who looks up a release finds both.

**2. The security model describes only the protections that a tunnel provides.**
False. It addresses what a tunnel protects and also what remains. Someone who has studied the protections and stopped there has covered half of the model.

**3. A wrong domain saved during setup can be put right afterwards.**
True. When setup has stored an incorrect domain, the stored value is what gets corrected.

**4. A wrong ID is handled as a different sort of problem from a wrong domain.**
False. Both are values that setup stored, and in both cases the fix is to correct the value.

**5. An expired connect token is the only expiry that breaks requests.**
False. Requests fail when any of three credentials expires: the connect token (90, 180 or 365 days), which lets a tunnel client connect to the tunnel and receive its requests; the server certificate (90 days), which identifies the proxy to Anthropic; or the certificate authority (5 years), which signs that certificate. Those certificate lifetimes assume that the stack's setup component creates the certificates. With an organization's own certificates, the upkeep differs.

**6. Members can skip signing in to an OAuth-protected MCP server through auto-connect.**
False. Auto-connect with Enterprise Managed Auth doesn't work through a tunnel, so each member signs in.